**Adding Claude Code's Zed keybinding by hand after a failed update**

An untouched Zed `keymap.json`, plus a message in Claude Code that shows a file path and a block of JSON, means the automatic keymap edit didn't go through. Nothing was written, so your existing keybindings are intact. Open the file at the printed path and paste the supplied block into the keymap's top-level array. The command that behaves this way is `/terminal-setup`, and one version of its message starts like this:

```text
Couldn't update your Zed keymap, so it was left unchanged.
To add the binding yourself, add this block to the keymap array in <path to keymap.json>:
```